A tenant administrator in Claude for government might open the Seats page of the tenant admin portal and find no number fields for a billing account. That happens when the Primary Owners of one organization manage the account's seats. The page identifies which organization it is by showing its name along with the words **Managed by**.